# Code Review: Extracting a Plan from a Claude Agent SDK Response

A teammate submits Python that reads the plan from a Claude Agent SDK agent running with `permission_mode="plan"` (plan only, no execution) on `claude-opus-5-5`. `messages` holds the streamed messages.

```python
text = "".join(block.text for msg in messages if hasattr(msg, "content")
               for block in msg.content if hasattr(block, "text"))
plan = re.search(r'<plan>(.*?)</plan>', text).group(1)
```

**Keep: reading the message stream.** Gathering text blocks from `msg.content` and pulling out what sits between `<plan></plan>` is the preferred route. It is the cleanest one because the content arrives straight from the agent's response.

**Change: the extraction.** The call lacks `re.DOTALL`, does no stripping, and assumes a match. The Claude Cookbook's chief of staff notebook returns `None` when the tags are absent or the content is empty or trivial:

```python
def extract_plan_from_text(text):
    """Extract content between <plan> tags, return None if not found or empty."""
    match = re.search(r'<plan>(.*?)</plan>', text, re.DOTALL)
    if match:
        extracted = match.group(1).strip()
        if len(extracted) > 200:
            return extracted
    return None
```

**Add: a path for missing tags.** If no tags turn up, fall back to the raw content, but only above 500 characters. Shorter text is rejected so that no empty plan file gets saved; longer text is kept so that partial information survives.

**Check: the prompt.** Tags appear reliably when the prompt demands them. The notebook's prompt bans Write, Edit and other file-saving tools and requires the entire plan in the response text inside `<plan> </plan>`. The agent may still save through the Write tool despite that wording, so this function should not be the only capture method.